Looking for the off switch for parallel tool calls among a request's top-level parameters is a dead end in the Claude API, because the switch sits one level down. It goes in the value passed as `tool_choice`, beside `type`, for example `{"type": "auto", "disable_parallel_tool_use": true}`. A C# or Go developer will find it under the name `DisableParallelToolUse`, and a Java or PHP developer under `disableParallelToolUse`. Both names refer to the field `disable_parallel_tool_use`.